Maximum availability and guaranteed geographic routing lead to different choices on Amazon Bedrock, for Claude models from Sonnet 4.5, Haiku 4.5, and Opus 4.5 onward. The first goal points to dynamic routing, which is what a global endpoint provides. The second points to a regional endpoint, which commits to routing data through specific regions in exchange for a 10 percent premium. Before implementing either, check whether the application calls `bedrock-runtime` or `bedrock-mantle`, since the guidance and code examples are separate for the two.